**Skipping the "where is your policy?" step**

The first time a staff member asks the Claude for Nonprofits plugin's policy lookup skill whether a use of Claude is allowed, Claude asks for the policy's location, and the person points to the document through a connector or drops it into the chat. Someone with the Owner role can spare staff that step by naming the location in one sentence, for example "Our AI use policy is the document called AI use policy in the shared Policies folder". The sentence goes in Organization instructions, under Organization settings > Organization and access.